A security engineer at a logistics company notices that every agent the company runs in Claude Tag reaches its internal systems with the same API key. He would like each one to carry its own credential that lasts only a short time.

Workload Authorization Grant (WAG) does this. It is an open standard built on OAuth, and it gives each agent in Claude Tag its own short-lived credential for an organization's systems, in place of a shared API key. Anthropic announced it on December 8, 2026, in public beta for Claude Tag. With separate credentials, the engineer can trace each agent across the company's systems and cut off one agent without replacing a shared key. Setup begins by connecting the company's OAuth authorization server in Claude Tag under Admin settings > Claude Tag > Federated agent access.